**My understanding is that running `/claude-api managed-agents-secure` in Claude Code tells you which settings need changing. Correct?**

Correct. The command produces a report, shown in the Claude Code terminal, that lists the settings to change for your Claude Managed Agents agent. The list comes from comparing the agent's settings with Anthropic's published security guide.

```
/claude-api managed-agents-secure
```

For someone preparing an agent for production, that report takes the place of a manual read-through: you get the settings to change from a single command, without having to go through the guide line by line against your configuration to find them.